`helm install` deploys the Claude Enterprise MCP tunnel chart to Kubernetes. The release name must keep `mcp-tunnel` in it, and the chart reference carries the version and digest that you verified. Chained after a successful install, `kubectl rollout status` follows the rollout of the `mcp-tunnel` deployment.

```bash
helm install mcp-tunnel \
  oci://us-docker.pkg.dev/anthropic-public-registry/charts/tunnel:<chart-version>@<chart-digest> \
  -n mcp-tunnel \
  -f values.yaml &&
  kubectl -n mcp-tunnel rollout status deployment/mcp-tunnel
```